**Does it matter which beta my Claude credit token came from when the second model dislikes a parameter?**

*I figured all tokens were equivalent.*

They aren't in this case. With fallback credit (beta), the options for a setting that the fallback model rejects depend on the request that produced the token.

If that request used `server-side-fallback-2026-07-01`, the retry may leave out `thinking`, `output_config.effort` or `output_config.task_budget` when the fallback model rejects the value. Delete the field entirely. Putting a different value in its place is not what this rule permits.

If the token came from any other request, a rejected setting leaves no valid way to redeem it, with effort and speed as the exceptions. Send the retry without `fallback_credit_token` instead.